**The no-extra-cost result and its paid counterpart**

The no-extra-cost result is the best Claude API configuration found at no more than today's cost. Whenever a latency lever that costs money was measured, such as fast mode or pre-warming, it appears side by side with the best configuration within the user's cost limit. Both list seconds, quality, cost per task and the number of runs behind them. The no-extra-cost result shows what the changes give with no money added, and the distance from it to the paid result is what the extra dollars buy.